An empty tab in a plant dataset reads as "nothing happened," whereas a tab that is absent and named tells the reader there is a gap. For that reason, a consolidation run without any export files reports production output, downtime, inspection, plan and lots as missing and does not ship them as blank tabs. Lots cannot be built because the only origin of lot numbers is the MES (manufacturing execution system) export or the quality export. This is how the Claude for Manufacturing plugin's `data-consolidate` skill instructs Claude to handle a connector-only run.